**Q: In the Claude Agent SDK email-agent demo, my action template has no field for button text or styling. Where do those come from?**

They belong to the `ActionInstance`, the object that the agent creates during a conversation by supplying parameters to a template. Its required fields are `instanceId` (a unique ID), `templateId` (the template it refers to), `label` (the button text, generated by the agent), `params` (passed to the template's handler function), `sessionId` and `createdAt`. Two fields are optional: `description`, for more context, and `style`, which is `"primary"`, `"secondary"` or `"danger"`.

```typescript
{
  instanceId: "act_abc123",
  templateId: "send_payment_reminder_acme",
  label: "Send payment reminder to ACME Corp for Invoice #2024-001",
  params: { invoiceNumber: "INV-2024-001", daysPastDue: 15 },
  style: "primary",
  sessionId: "session_xyz",
  createdAt: "2025-01-06T10:30:00Z"
}
```